**Reference: the income statement template in the financial-statements skill**

The financial-statements skill, part of the finance plugin in Anthropic's knowledge-work-plugins repository, gives Claude a fixed template for presenting an income statement. It is a standard multi-column layout, with amounts in thousands unless otherwise noted.

**Columns.** Six columns run across the page: Current Period, Prior Period, Variance ($), Variance (%), Budget Amount and Budget Var ($), the last being the dollar variance against budget.

**Rows, top to bottom:**

1. Revenue: product revenue, service revenue and other revenue, summed to total revenue
2. Cost of revenue
3. Gross profit
4. Operating expenses: research & development, sales & marketing, and general & administrative, summed to total operating expenses
5. Operating income (loss)
6. Other income (expense): interest income, interest expense and other, net
7. Income before taxes
8. Income tax expense
9. Net income (loss)

Interest expense is written in parentheses in the current and prior columns, as this excerpt shows:

```
OTHER INCOME (EXPENSE)
  Interest income             $XX,XXX    $XX,XXX    $X,XXX     X.X%
  Interest expense           ($XX,XXX)  ($XX,XXX)   $X,XXX     X.X%
  Other, net                  $XX,XXX    $XX,XXX    $X,XXX     X.X%
```

**Margins.** Three percentage rows sit directly beneath their profit lines, each filled in for the current and prior periods only. Gross margin follows gross profit, operating margin follows operating income (loss), and net margin follows net income (loss).

The skill states that it does not give financial advice and that qualified financial professionals should review every statement before it is used in reporting or filings.